A front-end developer is building an internal admin screen with a dropdown for how a company add-on should be offered to staff. He needs the exact list of choices so that his form never produces a string the API does not define.

The beta organization Plugins API on the Claude platform defines this set as the type `BetaPluginInstallationPreference`, which has four values:

```
BetaPluginInstallationPreference = "auto_install" or "available" or "not_available" or "required"
```

His dropdown therefore needs four options: `"auto_install"`, `"available"`, `"not_available"` and `"required"`. All are lowercase, and the two multiword values, `"auto_install"` and `"not_available"`, use underscores. He can show friendlier labels on screen while keeping these strings unchanged as the underlying values.